"Update failed" is the only message that a telecom operator's internal console shows when a change to Claude's Slack configuration doesn't go through, and admins keep asking what to fix. The developer decides to map status codes to useful text.

Three responses from the Claude Tag API (beta, Claude Enterprise organizations only) deserve their own messages:

| Status | Cause |
| --- | --- |
| `404` | `environment_id` names an environment or pool that the organization doesn't have |
| `400` | `environment_id` names an archived environment |
| `409` | Another change was made while the request ran |

The `environment_id` setting chooses where Claude's sessions run and accepts an active environment or a self-hosted runner pool. The `409` is a conflict error that the API can return under concurrent changes. It usually means that no setting was stored, which isn't a guarantee, so the console's message should say "usually" too.